A person who opens one of the Claude API's user profile Action URLs, the links that send an end customer to the Verification Portal, takes a particular action. The API distinguishes that action by its `type` field. The definition lists a single variant, `UserProfileEnrollEndUserAction`, on the right-hand side:

```
UserProfileAction = UserProfileEnrollEndUserAction
```

The name on the left, `UserProfileAction`, is the type that represents what the person opening the URL does.